**Three questions before choosing an agent**

An agent on Claude Platform lets Claude pick its own steps and tools. Before choosing one, answer these questions about the task:

- Is a better result worth the higher cost and the longer wait?
- Does Claude do this kind of task well?
- Can a wrong step be caught and recovered from, with tests, a review, or a rollback?

If any answer is no, stay with a workflow (requests ordered by code) or a single request. For support tickets, that means keeping the workflow for the kinds whose steps can be listed and sending the rest to a person.